If requests to Claude stop working on an `ant` CLI profile just after an administrative login to the Claude API, check how the privileged scope was requested. A token holding nothing except `org:admin` has no ability to call Claude. Such a token comes from this form of the command, which overwrites the usual scope list:

```sh
ant auth login --scope "org:admin"
```

The additive option is `--admin`, in `ant` 1.39.0 or later, although it doesn't keep other commands working when the profile already stores `org:admin` alone.